**Q: Can one Compliance API request pull the enforced settings for my whole tree, maybe by pointing it at the parent?**

No on both counts. The effective settings endpoint reads a single organization per call, and the parent organization is not a valid target. The UUID in the path has to belong to one of the parent's linked organizations.

The route is `GET https://api.anthropic.com/v1/compliance/organizations/{org_uuid}/settings`:

```bash
curl --fail-with-body -sS \
  "https://api.anthropic.com/v1/compliance/organizations/5a1b2c3d-4e5f-6789-abcd-ef0123456789/settings" \
  -H "x-api-key: $ANTHROPIC_COMPLIANCE_ACCESS_KEY" \
  -H "anthropic-version: 2026-10-21"
```

Both headers are shown above: your Compliance Access Key in `x-api-key`, and `anthropic-version: 2026-10-21`. The key needs `read:compliance_org_data`. For full coverage, take each linked organization's `uuid` from the List organizations endpoint and repeat the request.